# Briefing for a budget owner: reading Managed Agents cost figures

You approve spending for a team that uses Claude Managed Agents, a beta feature, and an engineer has sent you this excerpt from a session's `usage` field.

```json
{
  "list_cost": { "amount": "1250", "currency": "USD" },
  "active_seconds": 910.0,
  "server_tool_use": { "web_search_requests": 14, "web_fetch_requests": 0 }
}
```

**The session's list cost is $12.50, not $1,250.** The amount is a whole number of cents written as a string. It represents the session's cumulative consumption at public list rates.

**Running time is a priced item.** Runtime cost is based on `active_seconds` within `usage`: the total time in which at least one thread of the session was running. When several threads work concurrently, the overlapping time is counted a single time.

**Searches are charged per request and fetches are not.** `server_tool_use` counts server-executed tool requests for pricing. The 14 web searches are each priced into the list cost. The zero beside `web_fetch_requests` does not show that the agent avoided fetching. Fetch requests aren't metered, so the counter stays at `0`.

**Where to see this in the browser.** The Sessions page of the Claude Console (`platform.claude.com/sessions`) lists every session in the workspace with its status, agent, token usage, cost, creator, and creation time. Selecting a row opens the session viewer, which requires Developer or Admin access. There, the Session tab of the Inspector panel shows cumulative cost over time, the session's details and metadata, and spend against the session's budget when one is set. A budget's amount is also in cents, so `"500"` is $5.